Guests at a ski resort ask a chat assistant about lift status and snow depth. The TypeScript code behind it handles one tool request, sends the result back and prints whatever comes next. It breaks whenever Claude checks the lifts and then decides that it also needs the snow report, because nothing handles a second round.

The tool runner in the Claude TypeScript SDK (beta) takes over this cycle, which is called the agentic loop. It does the following:

1. Calls the Claude API.
2. Detects tool use requests in the response.
3. Executes the developer's tool functions.
4. Feeds the results back to Claude.
5. Repeats until Claude stops calling tools.

Iteration ends at that point, and the last message the runner yields is the final response to show the guest. Agents that need human approval, custom logging, conditional execution or async tools should use a hand-written loop.